To guard against lost values in Claude structured outputs, whichever model is used, avoid modeling sometimes-absent data as an optional property. An event description may or may not mention a venue, so the schema can demand the key and let its value be `null`. The recommended pattern is to mark each property required and allow `null` where the input could lack the value. On Claude 5.5 and earlier models, keep count of these properties, because they are tallied against the limit on union types.

```json
{
  "type": "object",
  "properties": {
    "title": { "type": "string" },
    "venue": { "type": ["string", "null"] }
  },
  "required": ["title", "venue"],
  "additionalProperties": false
}
```